**Decision guide: what form the cash-flow-snapshot forecast page takes**

In Anthropic's small-business plugin, the cash-flow-snapshot skill delivers a chat summary, an XLSX workbook and a forecast page on every run. The page is an addition to the chat summary and never a substitute for it. Its form depends on the `Output preference` recorded in the owner's `## Business context` block; a markdown file is never the default.

**If the preference is the visual artifact (the default) or "best for skill",** the page is rendered as HTML. The 30-, 60- and 90-day nets become stat tiles showing their confidence range, a table carries the transactions, and a header panel gives the sources and opening balance. A projected shortfall gets a critical status pill, while late-payer and thin-data flags get a warn pill.

**If the preference is docx or md,** the same content is delivered as a DOCX or markdown file.

**If the preference is notion,** the skill has Claude create a Notion page through the connector at a named destination, without overwriting anything.

**If the preference is canva,** each run creates a new Canva Doc named with the date, and tables are converted into lists.

**If Notion or Canva is preferred but not connected,** the page falls back to the visual artifact, and Claude is told to say that this is the reason.

Whichever form is chosen, the workbook still ships. It is built after reading `xlsx/SKILL.md`, contains Summary, Detail and Risks sheets (the last listing each flagged risk with its dollar impact and affected window), and is saved as `cash-flow-snapshot-[YYYY-MM-DD].xlsx`.